# Worked Example: Planning Dinner Out with Claude on Android

Priya has a Pro plan and wants to meet a friend for dinner. She arranges it from one conversation in Claude on her Android phone.

**Finding a place.** She asks, "What restaurants are near me?" She has never granted location access, so Claude requests it first. Once she agrees, Claude uses the device's location to suggest nearby restaurants. This step would not work for a member of a Team or Enterprise plan, since those members can't access the location tool at this time.

**Comparing on a map.** Claude displays the suggestions on an interactive map. Priya taps two of them to see more details and settles on one.

**Inviting her friend.** She asks Claude to draft a text with the restaurant's name and a meeting time. Claude shows a preview of the message. Priya taps the message card, which opens her messaging app with the text pre-filled. She changes one word and sends it the way she sends any other text. Claude prepared the wording, and the sending was hers.

**Leaving on time.** She tells Claude to start a 20-minute timer so she knows when to head out. Claude starts it automatically. Her Clock app runs the timer and notifies her as normal when it ends. An alarm request such as "Set an alarm for 7 AM tomorrow" works the same way: Claude creates the alarm and the Clock app handles it.

**Getting there.** When the timer ends, Priya selects the restaurant on the map. It opens in Google Maps, which gives her turn-by-turn directions.